Under the aia-generation skill in Anthropic's ai-governance-legal plugin (claude-for-legal repository), citations keep a tag showing their origin. Tool-retrieved ones carry `[Westlaw]`, `[EUR-Lex]`, `[regulator site]` or the name of the MCP tool that fetched them. Web results stay `[web search — verify]`, and citations the user supplied stay `[user provided]`. Claude is told never to strip or collapse these tags. The skill's reasoning is that tiering surfaces the real verification work: "a reader who verifies everything verifies nothing."